# Troubleshooting: a SPIRE workload cannot authenticate to the Claude API

This entry covers workloads that present a JWT-SVID, the signed token SPIFFE implementations such as SPIRE issue, to Anthropic's token-exchange endpoint under Workload Identity Federation with a `discovery` mode issuer.

## The issuer URL differs between places

Anthropic begins by comparing the token's `iss` claim with the registered federation issuers, then retrieves the JWKS (the set of signing keys) from the matching issuer's discovery document. Compare these three values:

1. `jwt_issuer` in SPIRE Server's configuration, which is stamped into every JWT-SVID as `iss`.
2. The `domains` list of the OIDC Discovery Provider, which decides the host that serves the discovery document and JWKS.
3. The URL registered with Anthropic as the federation issuer.

With `jwt_issuer = "https://oidc-discovery.prod.example.com"`, the provider needs `oidc-discovery.prod.example.com` under `domains`, and Anthropic needs that same URL registered.

## The token lives too long

An identity token is rejected when its lifetime is above the maximum configured on the federation issuer, 1 hour unless changed. Inspect `default_jwt_svid_ttl` on SPIRE Server first. If it is within the limit but one workload still fails, check whether that workload's registration entry overrides the lifetime. Using a SPIFFE issuer other than SPIRE gives no exemption from this rule.

## It works on one Kubernetes node only

Read the `parentID` of the registration entry, the record that maps the workload's selectors to its SPIFFE ID. A value such as `spiffe://prod.example.com/spire/agent/k8s_psat/prod-cluster/NODE_UID` is the auto-generated agent ID of a single node, so pods on other nodes are not covered. Parent the entry to a node alias to match workloads across the cluster.